Trail of Bits, a company that uses Claude for security and vulnerability research in source code, offers its own assessment of Claude in its listing in Anthropic's Powered by Claude directory. The listing reads: "Claude is ideal for rapid prototyping and exploring security-related ideas." This is Trail of Bits's claim, made in its own entry.